**Q: Our nightly job calls the Claude API and I don't love it running as one of our engineers. Is there some kind of identity meant for software?**

Yes, it is called a service account. In a Claude Console organization, the kind used for building with the Claude API, a service account is an identity that represents a program instead of a person.

Code acts as a service account in two cases: when it uses Workload Identity Federation, or when it uses a service account key. With either one, your nightly job operates under the program's identity instead of an engineer's. The Workload Identity Federation page in the Claude Platform docs has a "Service accounts" part with more detail.